**Q: MCP Apps: how does a server declare its UI?**

As a UI resource. MCP Apps is the optional Model Context Protocol extension for delivering interactive user interfaces from servers to hosts. In the design accepted in SEP-1865 (created 2025-11-21), each interface is a predeclared resource whose URI uses the `ui://` scheme. Predeclared means the server declares the resource ahead of time instead of embedding it in a tool result. The proposal chose this so that hosts can prefetch templates before a tool runs, keep presentation separate from data for caching, and review UI resources for security. SEP-1865 is a historical record, so confirm details against the current MCP specification.